**Operator's runbook: running the Python webhook service for self-hosted agent workers**

This runbook covers a FastAPI and uvicorn service built on Anthropic's sample Python handler for Claude Managed Agents (beta). The service starts a self-hosted worker when a webhook arrives.

**Provision.** Install the `anthropic[webhooks]` extra, which supplies the `standardwebhooks` module. Create the working directory, `/workspace` in the sample, and give the service's user write access. Do this before the first start.

**Configure.** Set `ANTHROPIC_ENVIRONMENT_ID` and two separate keys:

- `ANTHROPIC_ENVIRONMENT_KEY` authenticates the worker: `anthropic.AsyncAnthropic(auth_token=environment_key)`.
- The signing key verifies what comes in: `export ANTHROPIC_WEBHOOK_SIGNING_KEY="whsec_..."`.

**Start.** Pass `--timeout-graceful-shutdown` to uvicorn. The handler's `shutdown()` function, which cancels running work, is awaited after the `yield` in the FastAPI lifespan. uvicorn runs that code on SIGTERM, but only once open requests have finished, and the flag caps that wait.

**Interpret responses that start no work.** Both come from these lines:

```python
try:
    event = client.beta.webhooks.unwrap(raw.decode(), headers=headers)
except standardwebhooks.WebhookVerificationError:
    return {"error": "signature verification failed"}, 401
if event.data.type != "session.status_run_started":
    return {"status": "ignored"}, 200
```

A 401 means that the delivery failed signature verification. Check the signing key on the host, because that is the key used for this step. A 200 carrying `ignored` is normal: the delivery was verified, but its type wasn't `session.status_run_started`. Read the body as well as the status code, because completed work also returns 200, with `{"status": "ok"}`.